**Loading a plugin once its path is repaired**

You have removed a looping symlink, remounted a network share, or restored execute permission on a directory, and now the skipped plugin or component needs to load in Claude Code. There are two ways to finish recovering from a `path couldn't be checked` error: restart Claude Code, or stay in the session and run `/reload-plugins`.